The `/demand-draft` skill, in the litigation-legal plugin of Anthropic's claude-for-legal repository, explains that perfect tender under Uniform Commercial Code (U.C.C.) § 2-601 applies cleanly to single-delivery goods contracts but does not transfer cleanly to installment contracts. For those, the skill says, § 2-612 modifies the rule in two ways. A buyer can reject a nonconforming installment only when the nonconformity substantially impairs the value of that installment and cannot be cured. Treating the whole contract as breached requires that the nonconformity substantially impair the value of the whole contract.